`accepted_risk` is one of two attestation values in claude.ai Security posture for a recommended control that is not in place; `control_failed` is the other. An attestation is a person's recorded statement about the control. With `accepted_risk`, the organization accepts the risk, and an automatic or manual control counts as `passed` while the attestation is in effect. With `control_failed`, such a control is `failed`. A `passed` control is consequently not always an implemented one.